A product manager at a conference company is writing the help text for an upload form. Speakers will send recordings of their talks for quick transcription, and he needs to say how large and how long a recording may be.

The form relies on fast mode, the synchronous transcription path of Zoom Scribe. According to the Scribe troubleshooting guide, "Common Drift and Breaks", in the partner-built Zoom plugin of anthropics/knowledge-work-plugins, the current fast-mode API limits are a maximum file size of `100 MB` and a maximum duration of `2 hours`. A three-hour panel exceeds the duration limit, and a 150 MB keynote exceeds the size limit.

Staying under both limits does not guarantee a smooth browser experience. The same guide recommends fast mode for smaller, interactive files and batch mode for large uploads or longer media, where waiting synchronously through the web UI is brittle.